CRM data, call transcripts and emails are examples of the internal context that a company holds. Synthesizing across all of that context together with external signals, in order to drive actionable intelligence, is the job that one Claude marketplace listing attributes to its per-account agents. The agents belong to Actively AI, and the claim appears in the listing for the Actively plugin for Claude.